`anthropic.` is the prefix that model IDs carry on Claude in Amazon Bedrock, the route served by the `AnthropicBedrockMantle` SDK client. Code that uses this client names its model with an ID that starts with those characters. The guide at `https://platform.claude.com/docs/en/build-with-claude/claude-in-amazon-bedrock.md` shows the client in each language and gives the route's auth paths, its available features and its regions.